The **Edit connection** dialog in Claude Tag narrows a saved connector credential further than its allowed websites. A connector is Claude's own credential for a tool it uses from Slack channels. To open the dialog, an admin goes to the connector's page, finds the credential's row in the **Access from** table, and selects **Edit** from the **⋮** menu. Where the credential has an allow rule, the dialog restricts it by HTTP method and path, for example to allow `GET` but not `DELETE`.